Checking availability for a whole tournament is tedious in a tennis-club scheduler, where Claude has a court-calendar tool and many courts and dates to cover. The C# developer wants Claude to invoke that tool from code that it runs, and he is unsure which SDK types to import. His first guess is to look among the classes prefixed with `Beta`.

The feature is programmatic tool calling, and in the Claude API C# SDK it is non-beta. Three types matter: `CodeExecutionTool20260120`, the dated code execution tool paired with this feature, plus `ToolResultBlockParam` and `ContentBlockParam`. None of them carries a `Beta` prefix, and the request goes through `client.Messages.*` with this import:

```csharp
using Anthropic.Models.Messages;
```

Because `Anthropic.Models.Beta.Messages` also defines a `MessageCreateParams`, he takes the non-beta one to match the client path.